`02-breakouts/_shared/tool_library.py` is the file to edit when adding a tool category to anthropics/agent-sdk-workshop, the workshop repo for the Python Claude Agent SDK. A tool category is a group of tools that attendees can choose for their agent. The edit has three steps: define async functions decorated with `@tool`, bundle them using `create_sdk_mcp_server`, and add them to the `TOOL_CATALOG` dict at the bottom of the file. The bundling step looks like this:

```python
my_server = create_sdk_mcp_server(name="...", tools=[...])
```